Restricting a Workload Identity Federation rule on Claude Platform to tokens issued for a particular recipient means checking the JWT's `aud` claim. The comparison is exact: a rule expecting `reporting` is not satisfied by `reporting-v2`. Tokens that carry `aud` as a list pass as soon as any one entry equals the expected string. The matcher for this job is `audience` in the rule's `match` block, and it must be accompanied by `subject_prefix`, `claims` or `condition`.